To sort Claude's website rules by how recently they changed, a developer at a podcast network has been keeping dates in a side database. That table is unnecessary. The Claude Tag API (beta, for Claude Enterprise organizations only) stores these rules as a Bundle's domain entries, and each entry in a response carries `created_at` and `updated_at`, RFC 3339 timestamps for when it was added and last changed.

Besides the `match` and `action` objects sent when adding it, a returned entry also holds:

- `type`, which is always `bundle_domain`
- `id`, the entry's ID, beginning with `apr_`
- `bundle_id`, the ID of the Bundle
- `match.condition`, an extra condition in Common Expression Language, or `null`
- `read_only`, which is `true` for a read-only entry

Her report can call `GET /domains` under the Bundle's URL, collect the paginated results, and order them by `updated_at`.